**Q: Filling in a feature matrix for Claude Platform. For thinking, what do I put under status, ZDR, and platforms?**

Thinking, which lets Claude reason through a problem before it answers, has the status stable. It is eligible for zero data retention (ZDR), with a footnote: restrictions apply to Covered Models.

It is stable on each of these platforms:

- Claude API
- Amazon Bedrock
- Amazon Bedrock (bedrock-runtime)
- Claude Platform on AWS
- Claude Models on Google Cloud (Anthropic managed)
- Claude Models on Google Cloud (Google managed)
- Microsoft Foundry